To pull per-connector usage metrics from the command line, a Claude Enterprise administrator stores a key with the `read:analytics` scope in `ANTHROPIC_API_KEY` and sends it as a Bearer token, together with a version header set to `2026-10-21`:

```bash
curl https://api.anthropic.com/v1/organizations/analytics/connectors \
    -H 'anthropic-version: 2026-10-21' \
    -H "Authorization: Bearer $ANTHROPIC_API_KEY"
```

This minimal curl command calls the Get Connector Usage endpoint, which returns the organization's connector metrics sorted by connector name.